# Decision guide: put headersHelper on the marketplace or on the plugin entry?

Claude Code v2.1.238 or later accepts a `headersHelper`, a command that prints HTTP headers for authenticated plugin downloads, in two places: the marketplace's `url` source, or a plugin's entry in `marketplace.json`.

**Choose the `url` source when archives share the marketplace URL's origin and you don't want a prompt per install.** You write this command in a settings file, such as an `extraKnownMarketplaces` entry. It isn't part of the published catalog, so Claude Code doesn't request acceptance at every install or update, and the declaring settings file governs when it runs. The marketplace URL must start with `https://`. With any other URL the command is skipped, and only the values in the `url` source's `headers` field go out.

**Choose the plugin entry when one download needs its own headers.** Expect these limits:

- Claude Code refuses the plugin in a bulk install, from a plugin suggestion, or as a dependency, and sends the user to the plugin's own view in `/plugin`.
- The rest of a bulk install goes through.
- A plugin that depends on the refused one fails until the user installs the refused plugin separately.

**Don't assume an entry's command always prompts.** On v2.1.339 or later, two typed forms of `/plugin install` run the `headersHelper` command or `command` source first and show it afterward:

| Typed form | Condition |
| :- | :- |
| `<plugin>@<marketplace>`, typed or picked from the suggestion list | The official marketplace, or one declared in user settings, a `--settings` file, or managed settings |
| A git address such as `owner/repo` | Alone or after `--marketplace` |